**Reference card: `ant` flags that are easy to confuse**

Several flags in `ant`, the Anthropic CLI for the Claude API, sound alike or work as partners. Each entry separates one pair.

**`--format` and `--transform`.** The first chooses how output is rendered: `auto` (indented JSON, the default), `json`, `jsonl`, `yaml`, `pretty`, `raw`, or `explore`, which is an interactive TUI. The second chooses which data is kept, using a GJSON path. They interact on list endpoints, where the path is evaluated against every item unless the format is `raw`, in which case it is evaluated against the entire page.

**`--transform` and `-r`.** A path can select a string, and `-r` (long form `--raw-output`) prints that string unquoted, as jq does. Together they yield a bare value that a shell variable can hold, as in `--transform id -r`.

**`--max-items` and `--limit`.** List endpoints paginate automatically. `--max-items` caps how many results come back in total, whereas `--limit` is the page size requested from the server.

**`--format` and `--format-error`; `--transform` and `--transform-error`.** The `-error` versions do the same jobs for error responses. From `ant` 2.7.0, `-r` also strips the quotes from a string selected with `--transform-error`.

This command combines four of the flags to print at most 20 agents (a beta resource), three fields each, with any error rendered as JSON:

```sh
ant beta:agents list --transform '{id,name,model}' --format jsonl \
  --max-items 20 --format-error json
```

One exception applies to lists and streams: `explore` disregards `--transform`, `-r` and `--max-items`, and lists open it at a terminal when `--format` is omitted.